The `eager_input_streaming` flag goes on a tool definition and controls how the Claude API streams that tool's input. Set to `true`, it stops the API from buffering each tool-input parameter, so the input streams as it is generated. When the flag is absent, `input_json_delta` arrives in one burst at the end. This TypeScript example uses the beta `betaZodTool` helper in the option form supported from `@anthropic-ai/sdk` 0.136.0:

```typescript
const getWeather = betaZodTool({
  name: "get_weather",
  description: "Get current weather for a location",
  inputSchema: z.object({
    location: z.string().describe("City and state, e.g., San Francisco, CA"),
  }),
  run: async ({ location }) => `72°F and sunny in ${location}`,
  eager_input_streaming: true,
});
```